Claude Fable 5.2 and Claude Mythos 5.2, when used as an agent's own model in Claude Managed Agents (beta), narrow the advisor choice to two IDs: `claude-fable-5-2` and `claude-mythos-5-2`. The advisor is the model the primary thread consults mid-turn, set in the `advisor` member of the `multiagent` block. Any migration of an agent onto Fable 5.2 or Mythos 5.2 must therefore also set the advisor's `model` to one of those two.

```json
"advisor": {"type": "enabled", "model": "claude-fable-5-2"}
```